An event-planning app has an agent assembling a graded seating plan when the client cancels the venue. The developer wants a Stop button that halts this job and lets a different one begin.

Claude Managed Agents (beta, header `managed-agents-2026-04-01`) handles this with the `user.interrupt` event. In a session working on an outcome (a target result that a grader checks against a rubric), the interrupt pauses work on that outcome. A `span.outcome_evaluation_end` event then reports `result` as `interrupted`, and a new outcome can be started with `user.define_outcome`.

The handler needs to allow for an early click. The end event arrives even when the grader had not begun evaluating. If no `span.outcome_evaluation_start` fired before the interrupt, `outcome_evaluation_start_id` is an empty string, so code that looks up the matching start event should skip the lookup in that case.